**Argument style of `->raw` methods in the Claude API PHP SDK**

Methods under `->raw`, the accessor that returns the HTTP response in the Claude API PHP SDK, take their parameters as one array. Named arguments are not accepted there. The keys are the usual camelCase names, so the token limit is spelled `'maxTokens'`.

```php
$response = $client->messages->raw->create([
    'model' => 'claude-opus-5-6',
    'maxTokens' => 1024,
    'messages' => [['role' => 'user', 'content' => 'Hello']],
]);
```

The parameters for model, token limit and messages all travel inside that single array.